`--input-format stream-json` is a Claude Code flag, used with `claude -p`, under which each message on stdin has to be one JSON line ending in a newline. If a run fails with `stream-json input carried over 256M characters with no newline`, the usual cause is that the program on the other end of the pipe isn't a stream-json producer at all. A binary file or plain log output piped in by accident are typical examples. Check what is piped to stdin.